Before asking a junior researcher to write up a usability test, a design manager at a logistics company wants to know what the finished report will contain and in what order.

If the researcher uses `/research-synthesis`, a skill in the Design plugin from Anthropic's anthropics/knowledge-work-plugins repository, the result follows a Markdown template. It opens with the study name, the method (interviews, survey or usability test), the participant count, the date range and the researcher:

```markdown
## Research Synthesis: [Study Name]
**Method:** [Interviews / Survey / Usability Test] | **Participants:** [X]
**Date:** [Date range] | **Researcher:** [Name]
```

Seven headings follow: Executive Summary, Key Themes, Insights → Opportunities, User Segments Identified, Recommendations, Questions for Further Research, and Methodology Notes. The Executive Summary is a 3-4 sentence overview of key findings, so the manager can read the main results near the top.